A developer building a coding assistant on the beta types of the Anthropic Python SDK logs the body of every message in a conversation. After upgrading to v2, pyright complains about `message["content"]`, a line that passed for months.

In v2, `BetaMessageParam` is a union of `BetaUserMessageParam`, `BetaAssistantMessageParam` and `BetaSystemMessageParam`. The system type makes `content` optional, so the key may be absent from a message of unknown role. Either of these reads satisfies the checker:

```python
content = message.get("content")

if message["role"] != "system":
    content = message["content"]
```

A second rule concerns `clear_at` and `output_config`. They are keys of `BetaSystemMessageParam`, so a user or assistant message cannot have them. Both rules affect type checking only, and both apply to `BetaMessageParam` alone.